**Our backend saves Claude Haiku 5.5 conversations and resumes them through whichever of our two accounts is free. How should we handle the saved thinking blocks?**

Route each stored conversation back through the account that produced its thinking blocks. On Claude Haiku 5.5, `thinking` content blocks work only in the producing account or in an account linked to it, so picking whichever account is idle can send them somewhere they don't work.

In practice, record the originating account alongside each saved conversation and look it up when you replay. If account A generated a conversation on Monday, account A should be the one that resumes it on Tuesday. Plan for this even if your requests never set a thinking option, because Haiku 5.5 has adaptive thinking on by default and its responses may include these blocks.